`client.Files` is the entry point to the Files API in the Anthropic C# SDK for the Claude API. The types that go with it are declared in `Anthropic.Models.Files`. One use of this path is fetching Agent Skills output: call `client.Files.Download(fileId)`, then call `ReadAsStream()` on the response that comes back.

```csharp
using Anthropic.Models.Files; // Files API types, used with client.Files
```